Can a CI step or another unattended script talk to a Claude Managed Agents session through the `ant` CLI? It can, but attaching a terminal view is the wrong route, since `ant beta:sessions connect` depends on an interactive terminal in every mode except `--web`. A script reads from the session with `ant beta:sessions:events stream` and writes to it with `ant beta:sessions:events send`. The stream has to be opened first, as it misses anything emitted before it was open.